**Q: So if someone sells their own car through Autotrader's private-seller product, the AI writes the description purely from whatever the seller types in?**

Seller input is only part of it. Autotrader Private Seller Exchange (PSX), the Cox Automotive product that powers consumer peer-to-peer vehicle sales, uses Claude to automatically generate used vehicle listing descriptions by combining seller input with verified vehicle data. Human review and editing also stay in the process to ensure quality and accuracy. Anthropic's case study says this lets private parties market their vehicles more effectively while maintaining trust in the marketplace.